A freelance developer revives a prototype written against a very early build of Anthropic's Ruby library. After she moves it to version 0.1.0-alpha.1, constants fail to resolve, method calls reject their arguments, and `rescue` clauses name the wrong classes.

These symptoms match breaking changes in that release of the Anthropic Ruby SDK (anthropic-sdk-ruby), dated 2025-04-08:

- Models under deeply nested resources became nested.
- Path params not in the last position moved into the params argument.
- The error hierarchy became flatter.
- Request options signatures were improved.
- Const enums were supported.
- Top-level type aliases to relocated classes were removed.

She checks unresolved constants against the nesting and alias changes, moves every path param except the last into the params argument, reviews her `rescue` clauses against the flatter hierarchy, and revisits request options and enum references.